**Finding which Purview labels an organization blocks**

To see the Microsoft Purview sensitivity labels that an organization has itself chosen to block, read its effective settings through the Compliance API at GET `/v1/compliance/organizations/{organization_id}/settings`. Every label is identified by a pair: its Microsoft Entra tenant (`entra_tenant_id`) and its Purview ID (`label_id`). The array appears under the name `purview_blocked_sensitivity_labels`. Treat it as neither complete nor guaranteed. Blocks applied to that tenant by other means, such as another organization's list, do not show up, and labels on the list may go unblocked wherever label blocking is unavailable.